Requirements Gathering is the first of five steps in the system-design skill of Anthropic's Engineering plugin (repository anthropics/knowledge-work-plugins). It covers three kinds of input. Functional requirements describe what the system does. Non-functional requirements cover scale, latency, availability and cost. Constraints cover team size, timeline and the existing tech stack. High-Level Design follows as the second step.